**Q: Claude says it tested a change. Do reviewers just take its word for it, and where would anyone find proof later?**

Nobody relies on the claim alone, because the evidence comes from the toolchain. In Claude Academy's AI-native SDLC playbook, it is the literal output of `make test`, the build log, or the screenshot diff that Claude ran and pasted.

That evidence is logged in two places: the session transcript and the check run on the pull request (PR). The reviewer and any later auditor can both see it there.

Approval stays with a person. The code owner reviewing the PR approves the change and, since the mechanical evidence is already attached, can concentrate on intent and risk.